**Q: What goes into `ZoomMtg.init()` for Zoom's full-page web view, and how do I handle a page that might not send COOP/COEP headers?**

The Client View example in the Zoom plugin's Meeting SDK web reference (Anthropic's knowledge-work-plugins repository) passes four things: a `leaveUrl`, a `success` callback, an `error` callback, and `disableCORP`. It sets the last one to `!window.crossOriginIsolated`, so `disableCORP` becomes true when the page has no COOP/COEP headers. Those headers are `Cross-Origin-Opener-Policy: same-origin` and `Cross-Origin-Embedder-Policy: require-corp`, which the same reference recommends for optimal performance.

```javascript
ZoomMtg.init({
  leaveUrl: '/meeting-ended',
  disableCORP: !window.crossOriginIsolated, // Disable if no COOP/COEP
  success: () => {
    // call ZoomMtg.join() here
  },
  error: (err) => console.error('Init error:', err)
});
```